Before the Claude Platform CLI can call the Claude API, it needs credentials, and a Claude Console user can supply them in either of two forms. A user who already holds an API key from the Claude Console sets it as the value of the environment variable `ANTHROPIC_API_KEY`. A user who would rather log in with the Console account itself runs the login command of the `ant` CLI:

```sh
ant auth login
```